**Wrong-model scores and two safeguards**

A wrong-model score is an eval result produced by a model other than the requested one, and it measures nothing. The substitution may leave no trace apart from the `model` value in the Claude API response, so that value is the first safeguard. The second applies only where the provider exposes usage or billing records: compare the eval's aggregate against those records one time.